**Q: Is there a recorded Anthropic session where actual customers talk about shipping products on Claude Opus 4.7?**

Yes. Anthropic offers an on-demand webinar titled "Building Products on Claude Opus 4.7 — A Customer Success Story with Solve Intelligence and Blitzy." It brings founders and product leaders from those two companies together with a member of Anthropic's Applied AI team. Three speakers are featured. Marius Buleandra is on the Applied AI team at Anthropic and is a former YC founder. Sanj Ahilan is co-founder and Chief Research Officer at Solve Intelligence. Sid Pardeshi is co-founder and CTO at Blitzy. Because the webinar is listed as on demand, it is available as a recording and is not tied to a live time slot.